**Q: Need Python for an early-exit marker on unparseable input. Claude API.**

With Anthropic's Python SDK, put the instruction in the system prompt and pass the same marker string, called a sentinel, in `stop_sequences`. Generation halts when that string appears in the output. Here `MODEL` is your model string, `MEMO_SYSTEM` is your base system prompt and `bad_input` is the record to review:

```python
import anthropic

client = anthropic.Anthropic()

r = client.messages.create(
    model=MODEL,
    max_tokens=4096,
    stop_sequences=["<CANNOT_REVIEW>"],
    system=MEMO_SYSTEM + (
        "\n\nIf the claim record is malformed or unparseable, emit the literal "
        "token <CANNOT_REVIEW> immediately and stop."
    ),
    messages=[{"role": "user", "content": bad_input}],
)
```

The `stop_sequences` parameter takes a list of strings. `max_tokens` can stay at a generous 4096, because the sentinel handles the early exit and the ceiling only catches runaway responses.